**Feasibility review: five feature requests about file classification in Claude Enterprise**

Each request below was checked against the Compliance API's `purview_sensitivity_labels` field, which is in beta. It reports the Microsoft Purview Information Protection sensitivity labels (MIP labels) that a file carried when a member uploaded it.

**Request 1: show whether a PDF shared in a chat was marked Confidential.** Feasible. PDF, Word, Excel, and PowerPoint uploads to chats or projects are covered, and for files in chats the field can appear in Get file metadata and in the `files` entries of Get chat messages. Some organizations don't get labels, such as those on a HIPAA-ready Enterprise plan or with zero data retention.

**Request 2: show the same for project files using Get file metadata.** Not feasible by that route. For project files, the field is always absent or `null` in file metadata and chat messages. The file may be labeled anyway, and the Activity Feed might reveal it.

**Request 3: schedule Purview integration work.** Unnecessary. Anthropic reads labels out of the uploaded file, so nothing is turned on and Microsoft Purview needs no setup. It also follows that anyone able to edit the file can change or remove the values beforehand.

**Request 4: print the name that users see in Purview.** Feasible with a lookup. An entry's optional `label_name` is the name stored in the file and can differ from the display name. Files uploaded before December 9, 2026, have none, and some newer files don't store it. List the labels in Microsoft Purview and map each `label_id`, the label's GUID, to its display name.

**Request 5: reject uploads that have a given label.** Feasible with another feature. Label checks in Inference hooks allow or deny uploads by label, whereas the Compliance API shows what the labels were at upload.